Analysts at an insurance company complain that Claude Desktop makes them sign in again every time their token runs out. It started after their administrator typed in a custom list of permissions to request from the company login.

The cause is in `scopes`, a space-separated string inside the `inferenceIdpOidc` identity-provider object of Claude Desktop on 3P (since version 2.7032.0). When `scopes` is unset, the browser sign-in requests `openid profile email offline_access`. This deployment runs in ID-token mode, meaning `bearerTokenType` is at its default `id_token`, and in that mode `offline_access` is not added to scopes that the administrator sets. Without it, users sign in again each time the token expires.

The administrator fixes it by including the scope in the list herself:

```json
{
  "scopes": "openid profile email offline_access"
}
```